After two rounds without progress, what has to change is the judge's own sketch: a different mechanism for the same missing statement, or a different decomposition of the chain with a different missing statement. This instruction comes from the plan brief of `/math-proof:siege`, the math-proof plugin's multi-agent skill, where the missing statement is the one unproved step toward the goal. The brief rules out new special cases and breadth as a response and sends the next wave at that step, except when the judge returns to a proved goal to conclude. The stall is labelled 'main line stalled — no universal progress', with one line on what differs.